**I'm an org admin and want people to stop minting Claude API keys in the default workspace, without blocking keys everywhere else. Can I?**

Yes. Open the Security page in the Claude Console (`platform.claude.com/settings/security`), where organization admins have two settings for key creation:

- **Allow creating new API keys in default workspace** affects only keys scoped to the default workspace. Turn this one off for what you describe.
- **Allow creating new API keys** applies to the entire organization. Switch it off to stop key creation across the board.

The narrower setting is useful because the default workspace has no member list, which lets organization developers and admins create personal and workspace keys in it.